Hana, a regional manager, asks Claude about tomorrow's meetings on her company laptop and gets `AADSTS53003`, blocked by Conditional Access. She is puzzled, because the laptop is managed by IT.

For the local Microsoft 365 connector in Claude Desktop on 3P, this code means that a device-compliance policy is evaluating a sign-in that carries no device claim. Tokens from brokered sign-in, which goes through the OS identity broker on Windows and macOS, carry that claim. A browser sign-in is blocked by device-based policies unless the browser itself provides the device identity. Her administrator makes the laptop meet the brokered sign-in requirements for its platform, and Hana then restarts Claude Desktop. The restart matters: with `microsoftAuthBroker` at `auto`, a connector that fell back to the browser stays on the browser flow until the app restarts.